Budget Tracker is a Python example shipped in the `agent/` folder of the Claude Agent SDK Excel Demo, a local-development spreadsheet sample from Anthropic. Its output is a spreadsheet for financial tracking that uses formulas and data validation. After setting up the Python environment in `agent/`, which needs Python 3.9+, a developer runs the script from that folder.

```bash
python create_budget_tracker.py
```